To reuse a prompt in Claude Code by typing `/name`, or to add a capability that can be invoked automatically, create a skill. The file to write is `SKILL.md`, inside a folder named for the skill: `skills/<name>/SKILL.md`. Put it in a project's `.claude/` directory for that project or in `~/.claude/` for all projects. A prompt kept as one Markdown file in `commands/` is a command file, and it runs on the same mechanism.